**sec-default at `vcs.detect` and `vcs.diff`**

For these two events, Claude Code's built-in sec-default mod asks past the user tier (a person's plugins) first. A working copy or diff answered by the organization's tiers, the built-ins or the engine stands, including their own `unknown` for a diff, and only what none answered goes on to a person's plugins. A system beside or inside Git needs an organization's plugin. A person's plugin drops no Git status block, but its claim on the session's starting folder drops the shell tools' commit and pull-request steps for the whole session. Git's safety cautions stay in every folder.